**Asking Asana for a task's details**

A task's project and section together come from the `memberships` field in Asana's REST API. Dates come from `due_on`, `due_at`, `start_on`, `created_at`, `modified_at` and `completed_at`. Anthropic's asana-api skill (claude-tag-plugins repository) also counts `name`, `notes`, `html_notes`, `completed`, `assignee`, `assignee_status`, `projects`, `parent`, `num_subtasks`, `tags`, `custom_fields`, `dependencies`, `dependents`, `followers` and `permalink_url` as key task fields.

```
GET /tasks/{task_gid}?opt_fields=name,due_on,memberships
```

All of them are requested the way this example shows, through `opt_fields`.